An archive in `~/.claude/feedback-bundles/` is a problem report that the Claude Code VS Code extension saved locally and did not send. It is created on third-party providers or when Anthropic credentials are missing, with Claude Code v2.1.284 or later. Submitting the report did not deliver it, so passing it on is up to you. You have two ways to do that: give the archive to your Anthropic account representative, or add it as an attachment to a support request.